**Q: PDFs eat through my Claude usage fast. Is there a lighter way to ask about one?**

One option is PDF Token Saver, a plugin listed in the Claude marketplace on claude.com. Instead of attaching the file, you paste the link to the PDF and type your question, and Claude reads the text of the document. Tokens are the units in which the amount of text Claude processes is counted, and the plugin's listing says that reading the text this way takes about half the tokens of an attached PDF on average. That figure is the listing's own claim, and it is stated as an average, so the saving on any one document may differ from it.